**How do I control what a Claude Managed Agents sandbox can reach on the internet, and which setting should I default to?**

Outbound access is governed by the `networking` field of a cloud environment in Claude Managed Agents (beta). It offers two modes:

- `limited` confines the sandbox to the hosts you put in `allowed_hosts`. Setting `allow_package_managers` or `allow_mcp_servers` to `true` opens additional access, to package registries and code hosts or to the agent's configured MCP servers.
- `unrestricted` permits all outbound traffic apart from what a general safety blocklist stops.

Make `limited` your standard choice. The case for `unrestricted` is an agent that has to visit sites you have no way of listing ahead of time.